Frontline teams, in Anthropic's Enterprise AI Transformation Guide for Retail, are store associates, customer service reps and content creators. The guide says they should master AI as a daily tool. In practice this covers using AI-powered product information and inventory lookup, partnering with chatbots to handle routine inquiries, and generating on-brand content. It also covers understanding when technology enhances human judgment and when it replaces it.